Amara has settled her design: a hosted server that wraps her library's catalog service for Claude, with no interactive widgets. She needs starter code and is torn between something portable and something that goes live as quickly as possible.

Anthropic's `build-mcp-server` skill, in the `mcp-server-dev` plugin, ships a scaffolding reference file for each preference:

- `references/remote-http-scaffold.md` is a minimal remote Model Context Protocol (MCP) server in the TypeScript SDK and in FastMCP, a Python framework. The skill labels it the portable option.
- `references/deploy-cloudflare-workers.md` is a scaffold native to Cloudflare Workers, described as the fastest deploy path.

For a remote HTTP server with no UI, the skill says that it can scaffold inline from either file and finish the job itself, so Amara's project needs no hand-off to another skill.